After uninstalling a release from a game studio's Kubernetes cluster, Keiko lists the namespace and finds a Secret named `mcp-tunnel` still sitting there. She wonders whether the uninstall failed.

Nothing failed. In MCP Tunnels, the private beta that connects Claude to MCP servers on a private network, the credentials Secret is created by the setup Job rather than by Helm, so it survives `helm uninstall`. Stopping the deployment and deleting credentials are separate teardown steps, with archiving the tunnel through the Tunnels API in between.

Stop the deployment:

```shell
helm uninstall mcp-tunnel -n mcp-tunnel   # Helm
docker compose down                       # Docker Compose
```

Remove stored credentials at the end:

```shell
kubectl delete secret mcp-tunnel -n mcp-tunnel   # Helm
sudo rm -rf tunnel-data                          # Docker Compose
```

Keiko reads the tunnel ID from the Secret and archives the tunnel before deleting it.